A developer at a home renovation marketplace wants to summarize what changed between a "before" and an "after" kitchen photo. Her first version sends each photo in its own request, collects two descriptions and compares the text. The result misses details that neither description happened to mention.

The Claude API removes the need for that workaround. One request can carry multiple `image` content blocks, which are the entries in a message's `content` array that hold pictures, and Claude analyzes them jointly. She places both photos in the same `user` message and follows them with a question such as "How are these images different?".

Joint analysis is useful for comparing images, for asking about differences between them, and for working through a sequence. A contractor's quote scanned as several pages, for example, can be sent as several `image` blocks in a single request.